**Porting a TypeScript agent to Go, Java, C# or PHP**

A developer rewriting a TypeScript Claude API agent in Go finds a tool runner there but no counterpart to the deprecated option that made the TypeScript runner summarize its history on the client. Java, C# and PHP are in the same position: the tool runner exists, and client-side `compaction_control` is unsupported. Compaction for these languages happens on Anthropic's servers at a token threshold, alongside the tool runner. The piece to add to the request's `context_management` parameter is the `compact_20260112` edit.